**Why long chats through the Messages API repeat so much text**

An app that holds a conversation with Claude through the Messages API has to send the full exchange with each request, not only the latest question. On a third message, for example, four of the five messages in the list come from the previous turn: the three the app sent and Claude's reply. That repeated portion grows as the conversation goes on. To avoid having Claude read it from the beginning each time, and to make every turn quicker and less expensive, the app uses prompt caching.